**Zoom Marketplace: credentials for a Meeting SDK JWT**

The Zoom Marketplace, at https://marketplace.zoom.us/, is where the Zoom plugin's Windows authentication guide sends developers to obtain a JWT (JSON Web Token) for a Meeting SDK app. The developer creates or selects an app through "Develop" → "Build App" → "Meeting SDK". The "App Credentials" tab shows two values, the SDK Key (Client ID) and the SDK Secret (Client Secret). From there, the token is produced with the built-in JWT generator or created manually.